Fatima added a wrapper tool that bundles calls to her logistics bot, and her Python handler fails when it tries to read `location` from each bundled call's arguments. The value turns out to be text rather than a dictionary.

In the batch tool pattern from the Claude Cookbook (March 5, 2025), `batch_tool` receives an `invocations` array, and each item's `arguments` is a JSON string that must be parsed with `json.loads`. The handler loops over the invocations, runs each one, and joins the results with newlines. Below, `process_tool_call(tool_name, tool_input)` is her ordinary dispatcher that runs a named tool with a dictionary of inputs:

```python
import json

def process_tool_with_maybe_batch(tool_name, tool_input):
    if tool_name == "batch_tool":
        results = []
        for invocation in tool_input["invocations"]:
            results.append(
                process_tool_call(invocation["name"], json.loads(invocation["arguments"]))
            )
        return "\n".join(results)
    else:
        return process_tool_call(tool_name, tool_input)
```

The joined string becomes the `content` of the `tool_result` sent back to Claude through the Anthropic Python SDK.